**Q: How do an MCP client and server agree to use Tasks?**

Both sides name the same extension identifier, `io.modelcontextprotocol/tasks`. MCP Tasks is the Model Context Protocol extension for asynchronous long-running operations, and it is negotiated through capabilities. The client lists the identifier in its per-request capabilities, which travel in the request's `_meta`:

```jsonc
{
  "jsonrpc": "2.0",
  "id": 1,
  "method": "...",
  "params": {
    // Other fields...
    "_meta": {
      // Other fields...
      "io.modelcontextprotocol/clientCapabilities": {
        "extensions": {
          "io.modelcontextprotocol/tasks": {},
        },
      },
    },
  },
}
```

The server's half of the negotiation is to advertise that same extension in its own `server/discover` capabilities. After opting in, the client should be ready for the server to return a task handle in place of a final result.